For a company with a Business Associate Agreement (BAA) and Legacy Zero Data Retention (ZDR), the home for protected health information (PHI) depends on whether BAA coverage relies on Legacy ZDR. When it doesn't, PHI workloads use a separate organization with HIPAA readiness on. When it does, they use the Legacy ZDR workspace, in an organization that lacks the no-PHI record (Anthropic's record of a confirmation that no PHI is processed). Either way, a new organization, discussed with the Anthropic account team before the terms are accepted, hosts Enterprise Frontier Safeguards, a beta feature on Claude Platform.